**Q: FMP plugin for Claude: what's it meant for, and what does it claim about data quality?**

Its stated purpose is financial analysis and investment research. FMP's listing in the Claude marketplace on claude.com puts it this way: "Elevate your financial analysis and investment research with trusted, institutional-quality data." The words "trusted" and "institutional-quality" are the listing's own description of the data. In practical terms, the plugin supplies real-time and historical financial data through a suite of tools, and it supports research tasks such as screening stocks, pulling financial statements, looking up company fundamentals and reading earnings transcripts.